The `datahub-connector-planning` skill, part of the DataHub Skills plugin in the Claude marketplace, plans new DataHub connectors. It works in three steps. First it classifies the source system, meaning the system the new connector is being built for. Next it researches that system, using either a dedicated agent or inline research. Finally it generates a blueprint file named `_PLANNING.md`, which includes entity mapping and architecture.